**S&P - Deterministic Retrieval: An Introduction**

S&P - Deterministic Retrieval is a plugin in the Claude marketplace, listed at claude.com/marketplace/plugins/s-p-global under the tagline "Deterministic access to S&P Global data". It gives large language models (LLMs) and agent-based systems structured, API-driven access to S&P Global data. The intended users are a specific group: systems that know exactly what they need.

The plugin is built by Kensho. Its marketplace listing describes Kensho as S&P Global's AI innovation engine.

How the plugin works is summarized in the listing in three parts. On the input side, it uses defined parameters and structured queries. On the output side, the listing says the results are fast, predictable and cited. On the question of who directs the work, the listing says the customer keeps full control over orchestration, tool selection and execution.

Four kinds of work are named as those for which the plugin is ideal:

1. Company-specific research
2. Financial analysis
3. Transcript intelligence
4. Multi-entity comparisons

The descriptions of speed, predictability and suitability are the claims of the plugin's own listing. Taken together they describe a retrieval tool from Kensho for cases in which the request is already well defined, the query can be expressed in set parameters, and the customer decides which tool runs and how.